Before any value goes into a PDF form, Claude has to know whether the document has fillable form fields, because forms with fields and forms without them follow different instructions. Anthropic's pdf skill, published in the anthropics/skills repository on GitHub, makes this check the first step and tells Claude to work through the steps in order instead of jumping ahead to code. The check is this command, run from the folder holding the instructions file:

```
python scripts/check_fillable_fields.py <file.pdf>
```

Depending on what it reports, Claude goes to either "Fillable fields" or "Non-fillable fields" in FORMS.md.